`AnthropicOkHttpClient.builder()` in the Java SDK accepts a backend, and handing it `GoogleCloudBackend.fromEnv()` produces a client for Claude Models on Google Cloud (Anthropic managed):

```java
AnthropicOkHttpClient.builder().backend(GoogleCloudBackend.fromEnv()).build()
```

`GoogleCloudBackend` lives in `com.anthropic.googlecloud.backends`. The build has to declare both `com.anthropic:anthropic-java` and `com.anthropic:anthropic-java-google-cloud`, each at the same latest version. Like the platform's other SDK clients, this one is in beta.